When an identity provider's JWT is written to disk and replaced over time, a workload using Workload Identity Federation on Claude Platform needs the newest copy for each token exchange. The Anthropic SDK handles this by opening the file again every time it exchanges, provided the path is given in `ANTHROPIC_IDENTITY_TOKEN_FILE`. A different delivery method calls for a different setting: if the platform supplies the JWT itself in the environment and writes no file, the string belongs in `ANTHROPIC_IDENTITY_TOKEN`.

```bash
export ANTHROPIC_IDENTITY_TOKEN_FILE="/var/run/secrets/anthropic.com/token"
```